A purchasing agent receives a supplier's price for a machined housing. Her company has two versions of the drawing in circulation, and she needs to know which one the price covers and how the shop read the unmarked dimensions.

A quote built with the quote-build skill in Anthropic's Claude for Manufacturing plugin answers that in its assumptions. The skill's rule is that the customer quote states what was quoted, not how it was estimated. The assumptions name the drawing revision priced to and the tolerances as read, as in the skill's own example:

*"priced to PN-4471-B Rev 2; unspecified tolerances ±0.005 in per the drawing's general note"*

Any capability flag, raised when a tolerance is tighter than the plant has demonstrated on that process, appears as a statement of scope. How the prices were arrived at stays on the supplier's internal cost sheet.